**Found `v1alpha1` in our self-hosted Claude Managed Agents install. How urgent is it? Does the GKE version change anything?**

It changes the whole plan. GKE's automatic upgrades replace the Agent Sandbox add-on's `v1alpha1` API with `v1beta1`, and two versions mark the boundaries:

| GKE version | State | Action |
| --- | --- | --- |
| Before 1.36.3-gke.1767000 | GKE serves `v1alpha1` | Hold upgrades, then move to `v1beta1` |
| 1.36.3-gke.1767000 or later, before 1.37.2-gke.1325000 | Both APIs are served, and unmoved sandboxes can break | Hold upgrades and move immediately |
| 1.37.2-gke.1325000 or later | `v1alpha1` is removed, and no sandbox starts without the move | Recover the cluster |

In the last case, don't start with the move. Holding upgrades means configuring a GKE maintenance exclusion.